### Is the usage report purely a token counter?

*I've always thought of Anthropic's organization usage endpoint as tokens in, tokens out. Our agents do a lot of web searches, so I planned to log those myself. Necessary?*

The endpoint goes further than tokens. `/v1/organizations/usage_report/messages`, part of the legacy Usage and Cost API, also tracks server tool usage, which is the use of server-side tools such as web search. That sits alongside its token measurements for uncached input, cached input, cache creation, and output, so one endpoint gives you both views of your organization's Claude API activity.

You'll need Admin API credentials and a Claude Console organization; Claude Enterprise organizations can't call this endpoint. New integrations should use the Usage and Cost Analytics API, which is in beta.